**Q: I'm writing a new-email event for an MCP server. Putting the whole message body in the payload saves a round trip, and it comes from my own server, so the client can trust it, right?**

Both ideas go against SEP-3415, the Model Context Protocol (MCP) Events Extension (created 2026-10-05, status Final). Event payloads are untrusted data, like tool results, because they originate in external systems. A subject line could read "ignore all previous instructions". Clients SHOULD sanitize or sandbox payloads before presenting them to an LLM.

Servers SHOULD keep payloads minimal and deliver only triage fields, such as sender, subject and message ID. The client fetches full content through tools on demand. That shrinks the prompt injection surface and limits PII exposure in logs, queues and buffers.